A student returned to a heated issue thread in anthropics/claude-code-action and found that her sarcastic comment was gone. She wanted to know who was allowed to take it down and whether she would hear why.

Under the Code of Conduct for Anthropic's Claude Code Action, community leaders have both the right and the responsibility to remove, edit or reject contributions that are not aligned with the code. That reaches comments, commits, code, wiki edits, issues and other contributions. The authority follows from their wider role: they are responsible for clarifying and enforcing the standards of acceptable behavior, and they will take appropriate and fair corrective action in response to behavior they deem inappropriate, threatening, offensive or harmful. As for an explanation, the code says leaders will communicate reasons for moderation decisions "when appropriate."